**An eval with responsive user turns**

An eval whose user turns respond to the replies is the right test for output trimming in a multi-turn Claude API agent. In such an eval, each user message depends on what the agent just said. This matters because shortening replies, a way to cut output tokens and latency, alters what the user sees. A user who sees something different may do something different next, so the rest of the conversation can change. The effect of the trim is therefore measured over conversations in which the user side reacts.